When an approval page shows an app you don't recognize or trust asking for your Claude account details, click "Decline." Had you approved it earlier, look for it among your external apps and unlink it if it's there. This caution applies because Anthropic doesn't manage these apps, and each one's terms and privacy policy govern what you hand over. Confirming the app's name and web address first is the recommended check whenever you use Sign in with Claude, which is in beta.